**Submit for review** appears twice when you publish a Sign in with Claude OAuth app (beta) in the Claude Console. The first click, on the app's page, opens a dialog box, and you must save any unsaved changes on the app's tabs beforehand. The dialog box may show **Prove your domain**: add the TXT record to your DNS, click **Check**, and click **Continue** when the domain reads **Proven**. It may also show **Include your connectors** and a checkbox for accepting terms. The second click, in the dialog box, sends the app.